Notes reach a second agent session only when that session uses the same storage backend as the first. With the Claude API memory tool (`memory_20250818`), storage lives in the application. The Claude Cookbook's Python demo therefore passes Session 1's handler, `memory`, to the follow-up run through the notebook's helper function:

```python
memory_s2 = run_research_session(
    S2_TASK,
    memory_handler=memory,  # SAME handler as Session 1
    max_turns=12,
    label="memory/s2-with",
)
```

`S2_TASK` is the follow-up prompt. A run that should start with nothing saved receives a new instance instead, as in `empty_memory = MemoryToolHandler()`.